Uncommitted tracked changes don't survive the end of a Claude Code session on a self-hosted runner, a public beta feature for Team and Enterprise plans. To keep them, commit each working tree and push it to a branch named after the session. Set `IFS=':'`, because the workspace list is colon-separated, and use `diff-index` to pass over clean trees. This logic belongs in the `post-session` lifecycle hook. A non-zero exit there gets logged by the runner and doesn't change the session outcome.

```bash
IFS=':'
rc=0
g() { git -c core.fsmonitor=false -c core.hooksPath=/dev/null \
        -c commit.gpgsign=false "$@"; }
for ws in $CLAUDE_RUNNER_WORKSPACE_PATHS; do
  cd "$ws" || { rc=1; continue; }
  g add -A || rc=1
  g diff-index --cached --quiet HEAD && continue  # nothing to save
  g commit -q -m "runner snapshot: $CLAUDE_RUNNER_SESSION_ID ($CLAUDE_RUNNER_EXIT_REASON)" || { rc=1; continue; }
  g push -q origin "HEAD:refs/heads/rescue/$CLAUDE_RUNNER_SESSION_ID" || rc=1
done
exit "$rc"
```